**Q: What ways are there to get our own plugins or skills into Claude from the Plugins & skills page? Do I need a Git repo?**

A repository is only one option. In a Claude Team or Enterprise organization whose **Organization settings** has the **Plugins & skills** page, select **Add** and choose a source:

* **Upload a skill** or **Create a skill**: one skill for your organization
* **Upload a plugin**: a plugin zip
* **Create a plugin**: a plugin you write in the browser
* **Sync from GitHub** or **Sync from GitLab**: a plugin marketplace repository that contains your plugins
* **Add marketplace**: another source of plugins, such as one of Anthropic's catalogs

A role that only views libraries doesn't see the **Add** menu.